**`javascript_exec` inherits cookies, storage, and sessions**

`javascript_exec`, an off-by-default member (callable action) of the beta browser toolset in the Claude Python and TypeScript SDKs, runs script with the authority that the page itself has. That authority consists of the page's cookies, its storage, and its signed-in sessions. The consequence for setup is a limit on logins: the browser profile must not be signed in to an account unless you would hand that account's data and actions to Claude.